# Questions and answers: numbers-first reporting in the initiating-coverage skill

These answers concern Task 5, Report Assembly, of the initiating-coverage skill in the equity-research plugin of Anthropic's `anthropics/financial-services` repository.

**Which two named tables come from the `Income Statement` tab?**
Table 1, the Page 1 Summary Financials, and Table 2, the full income statement. Claude extracts both from the financial model workbook.

**How much does the page 1 table show?**
Six key rows appear: Revenue, Gross Profit, EBITDA, Net Income, EPS (earnings per share) and FCF (free cash flow). They span six years, 2022A, 2023A, 2024A, 2025E, 2026E and 2027E, with growth rates and margins. A denotes a historical year and E a projected one.

**What does the full statement add?**
Table 2 carries every line item, 40-50 rows in all. Its range is wider too, with five historical years (2020A-2024A) and five projected years (2025E-2029E), plus all margins and growth rates.

**Where is historical performance discussed in prose?**
That is the job of Financial Analysis, which examines the model's historical results and the trends in revenue, margins and cash flow. Claude is told to point to specific charts and tables and to lead with numbers.

**Does the Investment Thesis also start from figures?**
Yes. Written first among the Step 4 synthesis sections and set at 800-1,200 words, it has 3-5 key pillars. A pillar runs 200-300 words, opens with a key statistic, puts a number on the financial impact and includes a timeline.